A contributor adding an inventory reorder list for a hardware store thought the page looked plain. She sketched an orange color scheme, a banner picture across the top and a cheerful slogan about growing the business.

All three ideas break the house style of Anthropic's small-business plugin. Its `artifact-style.md`, which governs the HTML pages (artifacts) that skills produce, says not to invent a new palette per skill. Every artifact uses the shared color tokens, because "a one-off look defeats the entire point of a house style."

The file also forbids adding a hero, an illustration or marketing copy, with the reason "These are operating tools, not pitches." Her reorder list therefore keeps the shared tokens and opens with the standard header, which shows the business name, the page's job in one line and when it was generated.